**How do I make a field nullable in Claude structured outputs?**

*Coming from OpenAPI, I wrote `nullable` and got an error. What's the equivalent?*

`nullable` is an OpenAPI keyword that isn't part of JSON Schema, so the Claude API returns a 400 error for it. Use a type list that includes `null`:

```json
{ "type": ["string", "null"] }
```

A different form is needed when the schema has `enum`, `const` or `allOf`. Put that schema in one branch of an `anyOf`, with `{"type": "null"}` as the other branch:

```json
{
  "anyOf": [
    { "type": "string", "enum": ["open", "closed"] },
    { "type": "null" }
  ]
}
```

JSON outputs and strict tool use follow the same approach. Some rules and limits differ on Claude 5.5 and earlier models.